**Python Agent SDK, `can_use_tool` callback: what arguments, what return type, which imports?**

The permission callback that you pass as `can_use_tool` in `ClaudeAgentOptions` is a coroutine with three parameters: the tool's name as a `str`, the tool's input as a `dict`, and a `ToolPermissionContext`. It returns a `PermissionResultAllow` to let the call proceed or a `PermissionResultDeny` to block it. Import all three types from `claude_agent_sdk.types`.

```python
from claude_agent_sdk.types import (
    PermissionResultAllow,
    PermissionResultDeny,
    ToolPermissionContext,
)


async def handler(
    tool_name: str, input_data: dict, context: ToolPermissionContext
) -> PermissionResultAllow | PermissionResultDeny:
    return PermissionResultAllow(updated_input=input_data)
```

Define it with `async def`. Also leave the tools that it should check out of `allowed_tools`, since allow rules approve calls ahead of this callback.